**How to request a handoff spec with `/design-handoff`**

The `design-handoff` skill belongs to the design plugin in Anthropic's anthropics/knowledge-work-plugins repository on GitHub. Use it once a design is ready for engineering and the team needs a spec sheet. That sheet covers layout, design tokens, component props, interaction states, responsive breakpoints, edge cases and animation details.

**1. Run the command with an argument.** Type `/design-handoff` and follow it with either a Figma URL or a description of the design:

```
/design-handoff <Figma URL or design description>
```

When the argument is a Figma URL, the skill instructs Claude to pull the design from Figma. Without one, Claude is told to work from the description or screenshot you provide.

**2. Share the Figma link if you have one.** The skill's first tip for users says a link lets exact measurements, tokens and component info be pulled.

**3. Raise the edge cases you are worried about.** A question like "What happens with 100 items?" helps with specifying boundary conditions, according to the skill's second tip. The skill already names four edge cases that a handoff should include: minimum and maximum content, international text (which means longer strings), slow connections and missing data. A question about 100 items relates to the first of these, maximum content.

**4. Name your tech stack.** The third tip uses "We use React + Tailwind" as its example. Stating the stack helps the skill give implementation notes that are relevant to the team's code.